Up to 500 characters of your own wording, such as who to contact or where to ask for an exception, can close the error shown for a denied request or file in Claude Enterprise Inference hooks. Above that text sit a blank line and, if your AI security server supplied one, the `deny_reason` for that request. Write nothing and users get a built-in line telling them to contact their administrators. Turn the appended text off and they see the `deny_reason` alone. The setting is **Custom blocked prompt message**.